Sofia produces property tours for a real estate office using an agent built on Claude. One finished video had a garbled stretch in the middle, and the agent reported success anyway. She has started scrubbing through every file before it goes out.

Claude needs a way to observe what it made, an approach called environment inspection. For visual quality, the video creation agent's system prompt can instruct Claude to use FFmpeg to extract screenshots from the video at regular intervals. The instruction can be a single line:

```
Use FFmpeg to extract screenshots from the video at regular intervals to confirm visual quality.
```

Sampling at regular intervals yields stills from across the length of the tour, and Claude uses them to confirm how the video looks. For Sofia, the check helps Claude catch visual errors early and ensure that the final output meets expectations.